**Steering multi-organization members at Claude Desktop sign-in**

Some members belong to more than one Claude organization. An admin can require them to switch to the admin's organization on signing in to Claude Desktop, using "Require this organization in Claude Desktop". The requirement has limits: signing in with a different account remains possible, and the switch itself may be prevented by device management or by the settings of another organization. The Compliance API's Get effective organization settings endpoint reports it as the boolean `claude_desktop_organization_required`.